Zoom Mail integration uses four OAuth scopes, listed as required scopes in the Zoom Mail reference of the partner-built Zoom plugin for Claude. `mail:read` allows reading mailbox data, and `mail:write` allows sending emails and creating drafts. Each has an admin counterpart: `mail:read:admin` grants admin read access, and `mail:write:admin` grants admin write access.